**Q: People have been signing in to our Claude for Government tenant for months, and we're only now adding SCIM. I figure I should delete their accounts so the directory can recreate them cleanly. Right?**

You don't need to. Connecting SCIM directory sync preserves existing accounts, and none needs deleting first. Each directory entry links to the account that has the same email address. The link forms when a provisioning rule, which places directory-managed people by group, names that person's organization. Failing that, it forms at the latest at their next sign-in once they belong to an organization.

Keep the timing in mind for departures: a deactivation in your directory reaches an account only after that account is linked.